A report that turns null spend into zero loses information in Claude Enterprise skill analytics. Null appears in both amounts if the organization lacks spend reporting, or if an `office_agent` product cut predates 2026-06-18, when Office Agent attribution data starts. Zero is a measured result: "0" says either that no overage spend was attributed (`estimated_overage_spend`) or that there was attributable usage of which this skill received none (`attributed_list_price`). The two fields are returned by Get Skill Usage, the beta Claude API endpoint at `GET /v1/organizations/analytics/skills`, which requires `read:analytics`.